A team lead named Gustavo keeps seeing tickets that mention both a plan and a payment. His rules bounce them between the people who manage accounts and the people who handle charges.

The Claude Cookbook recipe "Basic workflows" (December 19, 2024) shows how content-based routing treated one such ticket. Its Python routing example has an LLM call explain its reasoning and pick one of four prompts, "billing", "technical", "account" or "product", which then writes the reply. Sarah's test ticket reported a $49.99 charge on her credit card when she thought she was on the $29.99 plan, and asked for an explanation and an adjustment if it was a mistake. In the sample output, the selected route was "billing". The reasoning noted that although the ticket touched on account plans, the core issue was charges and payment processing.

Gustavo can test his own mixed tickets this way, keeping in mind that the recipe is not production code.